An oversized request to the Claude API is rejected; a tool result inside it is never trimmed to fit. This matters when a command like `find . -name "*.py" | xargs grep "pattern"` matches an enormous number of lines and the whole output is placed in a `tool_result` block. The fix belongs in the developer's code, which should truncate the text first. This output limit is one of the limitations of the bash tool, which lets Claude request shell commands that the application runs.